**Editor's Checklist for Blog, Email and Web Copy**

This checklist restates the channel writing advice in `content-creation`, a skill in the marketing plugin of Anthropic's anthropics/knowledge-work-plugins repository on GitHub. The file is marketing/skills/content-creation/SKILL.md, and its guidelines and frameworks cover blog posts, social media, email newsletters, landing pages, press releases and case studies. CTA stands for call to action.

**Blog drafts**
- Does the text read at an 8th-grade level for a broad audience, or higher if the readers are technical?
- Are paragraphs 2-4 sentences long?
- Does a subheading appear every 200-300 words?
- Do bulleted and numbered lists break up the text?
- Does each section offer at least one data point, example or quote?
- Is the voice active, and does each section put its key information up front?

**Email drafts**
- Does the subject line create urgency or curiosity, or state clear value?
- Is the message personalized by name, company or behavior where possible?
- Is there one primary CTA, and does it stand out visually?
- Can a reader scan the body through bold phrases, short paragraphs and bullets?
- Are subject lines, send times, CTA copy and layout being tested?
- Was it designed for mobile first? The skill's reason is that most email is read on mobile.

**Landing and product pages**
- Does the copy open with benefits rather than features?
- Does it speak to the reader as "you"?
- Has jargon been minimized, except where the audience expects it?
- Can every section answer the reader's "so what?"
- Has friction been reduced through fewer form fields, clear next steps and trust signals near the CTAs?